An auction house supplied its own bucket to the vendor of its lot-description generator, and the vendor plans to send the auction house's traffic from the Google Cloud project it already uses for everyone else.

That plan breaks a rule of Enterprise Frontier Safeguards (EFS), the beta feature (Preview on Google Cloud) that stores retained prompts and responses for Claude Models on Google Cloud (Google managed). When an end customer holds its own key and bucket, the vendor must not send that customer's Messages API requests from the project where the vendor saved its own bucket.

The vendor asks its Anthropic account team to set up the sending projects. Each one must have no EFS bucket set, and no other organization can use it for EFS. Ignoring either condition has two possible results: the requests might fail, or the auction house's data might never arrive in its bucket.